The route limit is what the tunnel client of a Claude Enterprise MCP tunnel refers to when its log contains `exceeds limit 100`. You have three ways to resolve the error. Remove routes from the tunnel, move some of them to another tunnel, or ask your Anthropic account team about the limit.